**A two-hour session token for Zoom video**

Two hours, or 7200 seconds, is the lifetime of the token in the Zoom plugin for Claude's server-side example. The expiry is computed from the current time in seconds, the same value that fills `iat`:

```typescript
iat: Math.floor(Date.now() / 1000),
exp: Math.floor(Date.now() / 1000) + 7200 // 2 hours
```

Alongside those timestamps sit the session name under `tpc`, the role under `role_type`, `version: 1`, and an `app_key` taken from the environment variable `ZOOM_VIDEO_SDK_KEY`. Together these six fields form the Video SDK JWT payload for the Zoom Video SDK UI Toolkit.